**What the file tools can reach, and what they can change**

A self-hosted Claude Managed Agents sandbox runs tool calls in your own container, and the working directory is where file access starts. With the `ant` CLI worker it is set by `--workdir`: tools operate in that directory, tool calls are sandboxed to it, and it defaults to `.` when the flag is absent. The agent's skills also land there. In the SDK, `AgentToolContext`, the object from which the tools are built, downloads them into `{workdir}/skills/<name>/` ahead of the first tool call when it receives `client` and `session_id`. The SDK and the CLI both mark those files executable, and anyone who writes their own download must set the permissions.

`AgentToolContext` then applies two lists.

The first governs reach. The tools `read`, `write`, `edit`, `glob` and `grep` stay within the working directory plus `allowed_roots` (also spelled `allowedRoots` / `AllowedRoots`, depending on the SDK). An agent that must read `/data/fixtures` from outside `/workspace` needs that directory added here. The former SDK option `unrestricted_paths` is not accepted any more and raises when passed. The CLI's `ant beta:worker poll` does still list an `--unrestricted-paths` flag, next to `--log-format` and `--max-idle` (default `60s`), all covered by `ant beta:worker poll --help`.

The second governs change. Under any directory in `read_only_roots` (`readOnlyRoots` / `ReadOnlyRoots`), `write` and `edit` refuse the path. The SDK's `EnvironmentWorker` puts the session's memory store directories into these lists without being asked.

Neither list applies to `bash`. A shell command can touch a path outside `allowed_roots` or alter a file under `read_only_roots` as far as `AgentToolContext` is concerned, because the confinement is a guardrail for the five file tools only.